**I'm new to Zoom's Meeting SDK and keep finding stuff about steering other people's cameras. What do I use for my own camera hardware?**

Use `ICameraController`, which gives device-level control of the local user's camera. It is available only on Windows. You obtain it by calling `GetMyCameraController()` on the `IMeetingVideoController`, and the Zoom plugin's Meeting SDK guide wraps that code in a `WIN32` guard:

```cpp
#if defined(WIN32)
IMeetingVideoController* videoCtrl = meetingService->GetMeetingVideoController();
if (!videoCtrl) return;

ICameraController* cameraCtrl = videoCtrl->GetMyCameraController();
if (!cameraCtrl) return;
#endif
```

The guide cautions that the details of this interface depend on the SDK version, so check the headers of the version you have. Remote pan, tilt and zoom belong to a different helper, `IMeetingCameraHelper`.